**Q: Once an MCP server's skill is cached on my machine and the server is disconnected, it's basically a local skill, isn't it?**

Living on local disk doesn't change its status. SEP-2640, the MCP Skills Extension (created 2026-04-23, Final), says a disk cache of MCP-served skill content MUST be located outside every path the host searches for filesystem skills. Content loaded from that cache MUST still count as having arrived over MCP for the no-implicit-local-execution rule, which forbids host-side code execution without explicit per-skill user approval. This holds after a host restart and after the originating server is disconnected, so cached bytes never earn filesystem-skill trust. When you remove a server, the host SHOULD also delete that server's cached skill content.